A request from Claude to a service that isn't a Google API can't be carried by a Google Cloud identity connected through Claude Tag's federated agent access, so that request calls for another connection. A request meant for a Google API calls for a look at the host Claude actually used. Deciding which of these cases applies is how you clear the HTTP 403 whose reason is "request blocked: this Google credential only works for requests to Google API hosts".